**Q: I assumed I could copy the commands out of binder-gauntlet's `steps.md` and paste them into my terminal. Is that right?**

No. The binder-gauntlet step catalogue in Anthropic's life-sciences repository writes its commands generically on purpose, and nothing in it is a real flag of any tool. It describes the shape of each command, such as what goes in and which folder the output lands in.

The exact invocation of each tool on your machine, or in your image, is what your own `TOOLS.md` file records. You begin from the supplied `TOOLS.md.example`. With the repository cloned to `~/life-sciences`, the quickstart copies it into the working folder like this:

```bash
cp ~/life-sciences/binder-gauntlet/TOOLS.md.example TOOLS.md
```

You then fill it in to tell Claude how to call each tool.